**Q: Before comparing a member's cost from the Usage and Cost Analytics API with their Claude Enterprise cap, do I have to convert one side from dollars?**

Neither side is in dollars. Every monetary value on the Spend Limits API and on the Usage and Cost Analytics API is a decimal string in minor units, such as cents. That covers a limit's `amount`, a member's `period_to_date_spend`, and a cost row's `cost.amount`.

Two practical consequences follow. The values arrive as strings, so parse them before doing arithmetic. Conversion to major units is needed only for display: a limit with `"amount": "75000"` and `"currency": "USD"` is $750.00. The same rule applies when you write, so a $750 cap is sent as the string `"75000"`.